**We pull down plugin files to review the code. Does that leave a trace in the Activity Feed?**

That depends on who owns the plugin. With the Claude Enterprise Plugins API, you fetch a version's files here:

```
GET /v1/organizations/plugins/{plugin_id}/versions/{version}/content
```

If the plugin is member-owned, the download is recorded on the Compliance API Activity Feed as `claude_plugin_archive_accessed`. A record isn't guaranteed, so a missing event doesn't prove that nobody downloaded the archive.

No other read through the Plugins API is recorded. Listing plugins, looking up versions, reading shares or installation settings, and downloading an archive of a plugin that isn't member-owned all produce no event.